**$20 per seat, 20 seats minimum**

Twenty seats is the smallest order Anthropic accepts for one of its Claude plans, and each of those seats is priced at $20 a month with annual billing. Usage comes on top of the seat charge and is invoiced as a separate item at standard API rates. The plan with this two-part structure of seat fee plus usage is Claude Enterprise.